# How to place video and share subscriptions in the Zoom Video SDK for Windows

These steps follow the delegate reference in the Zoom plugin of anthropics/knowledge-work-plugins. They apply to a C++ class that implements `IZoomVideoSDKDelegate`, the SDK's callback interface.

**1. Keep video subscription out of `onUserJoin`.** That callback fires when users join and, like `onUserLeave`, passes an `IZoomVideoSDKUserHelper*` and a list of users. The other user callbacks report a host change (`onUserHostChanged`, with helper and user) or a manager or name change (`onUserManagerChanged` and `onUserNameChanged`, with the user alone).

**2. Subscribe to video in `onUserVideoStatusChanged`.** The template marks this as important.

**3. Subscribe to shares through `shareAction`.** `onUserShareStatusChanged` fires when share status changes, and its third argument is what you use to subscribe.

```cpp
void onUserVideoStatusChanged(IZoomVideoSDKVideoHelper* helper,
                              IVideoSDKVector<IZoomVideoSDKUser*>* userList) override {
    // IMPORTANT: Subscribe to video here, not in onUserJoin
}

void onUserShareStatusChanged(IZoomVideoSDKShareHelper* helper,
                              IZoomVideoSDKUser* user,
                              IZoomVideoSDKShareAction* shareAction) override {
    // Called when share status changes - use shareAction to subscribe
}
```

**4. Catch failures.** A failed video subscription arrives in `onVideoCanvasSubscribeFail(ZoomVideoSDKSubscribeFailReason reason, IZoomVideoSDKUser* user, void* handle)`. For shares, `onShareCanvasSubscribeFail` reports a failed subscription and `onFailedToStartShare` reports a share that did not start.

**5. Follow the share as it changes.** `onShareContentChanged` covers the content type and `onShareContentSizeChanged` the size. `onShareSettingChanged` reports new share settings, and `onSharingActiveMonitorChanged` reports a change in the active monitors displaying the share. The Windows template also contains `onUnsharingWindowsChanged`, but that callback is macOS only.